Claude Sonnet 5.6 has available (non-beta) status for the computer use tool, the Messages API feature that gives Claude screenshot, mouse and keyboard control of a desktop. The platforms that list it are the Claude API, Claude Models on Google Cloud (Anthropic managed and Google managed), Microsoft Foundry (hosted on Anthropic and hosted on Azure), Amazon Bedrock (bedrock-runtime) and Claude Platform on AWS. One platform is missing: Amazon Bedrock, as distinct from bedrock-runtime, does not list Sonnet 5.6 for computer use.